**Lab exercise: checking an integral with Claude's code execution tool (Python SDK)**

*Goal.* Have Claude verify a calculus answer by running code. The code execution tool gives Claude a secure, sandboxed container for this purpose.

*Step 1: send the request.* Declare the tool with a `type` and a `name`. It takes no schema.

```python
tools = [{"type": "code_execution_20260120", "name": "code_execution"}]
messages = [{
    "role": "user",
    "content": "Write a script that integrates x**2 * exp(-x) symbolically, "
               "then checks the result numerically. Run it.",
}]
response = client.messages.create(
    model="claude-opus-5-6", max_tokens=16000, messages=messages, tools=tools
)
```

*Step 2: notice what the one declaration unlocked.* Two capabilities come with it automatically. `text_editor_code_execution` creates, views and edits files, which covers saving the script. `bash_code_execution` runs shell commands, which covers launching it. Neither needs its own entry in `tools`.

*Step 3: match the task to the installed libraries.* The container's math libraries are sympy and mpmath, both relevant here. Its utility set consists of tqdm, python-dateutil, pytz and sqlite3, so a follow-up exercise could, for example, record each checked answer in a sqlite3 table.

*Step 4: test the boundary.* Suppose a classmate rewrites the prompt to demand a different computer-algebra package that is not pre-installed. The plan cannot work. The container is isolated and has no internet access, so nothing can be installed at runtime, and the script has to rely on the libraries already present.

*Question for review.* A script tries to download a table of reference values from a website. What happens, and why?

*Answer.* The download is not possible, for the same reason the extra package is unavailable: code in the sandbox cannot reach the internet.